**Q: I hit `f` in Claude Code's `/usage` and it just closed with `Nothing was sent. Turn off Remote Control to use fixes.` What went wrong?**

Remote Control connected while you had `/usage` open. The `f` fix shortcut (Claude Code v2.1.305 or later), which applies usage recommendations on Pro, Max, Ultra, Team, and Enterprise plans, doesn't work during a Remote Control connection. While Remote Control is connected, the footer doesn't display an `f` hint at all.

To get it working again:

1. Disconnect Remote Control.
2. Run `/usage` at the Claude Code prompt.
3. Press `f` once more.